**Overfitting by keyword in Agent Skill descriptions**

Overfitting, in the optimization of an Agent Skill's `description`, includes copying specific keywords from failed eval queries into the text. Avoid that. Find the general category or concept that the failed queries represent and write the description to address it. When several iterations leave progress stuck, try a structurally different description instead of further incremental tweaks, because a new framing or sentence structure may break through where refinement cannot.